**We maintain an MCP server. I assume the Claude.ai session initialization change means we have to update our server code, right?**

No, according to Anthropic's draft announcement "Reduced MCP session initialization overhead" in the anthropics/claude-ai-mcp repository. Its Action Required heading states: "No action required. This is a performance improvement." The draft lists the change's type as Improvement. What it describes is Claude.ai performing fewer initialization handshakes and round-trips when it sets up a session with an MCP (Model Context Protocol) server, which shortens connection times. It asks nothing of server maintainers. Keep in mind that the announcement is marked "Draft - needs comms review", so the no-action guidance comes from draft text that was still awaiting communications review.